**Decision Guide: Matching a Search Console Problem to a Skill**

This guide covers four skills from GSC (Search Console) Optimizer - Automations.app, a Claude marketplace plugin for technical work with Google Search Console (GSC). Each recommendation follows the use that the plugin's listing states for the skill.

**If the counts disagree,** choose `gsc-api-completeness-reconciliation`. Search Console numbers can come from chart totals, aggregate API requests, dimensional rows or CSV exports, and this skill reconciles those four. It is described as doing so without confusing privacy omissions, row caps, aggregation or sampling.

**If an API request is invalid,** choose `gsc-api-filter-compatibility`, whose stated purpose is repairing such requests. Five things are validated:
- Search Analytics filter operators
- dimension grouping
- search appearance
- branded classification
- advanced search scope compatibility

**If the question is about dates,** choose `gsc-api-freshness-windows`. The listing gives three occasions for it: comparing reports, detecting incomplete days and scheduling authorized incremental retrieval. Its work is to design date windows and freshness metadata for three kinds of Search Console API results, namely final, recent and hourly.

**If a connector is being designed or needs troubleshooting,** choose `gsc-api-access-and-revocation`, which applies to a GSC API or MCP connector. The review it performs takes in OAuth scopes, property permissions, grant isolation, revocation and authorized read-operation allowlists.

Two of these cases both involve setting figures side by side. Disagreeing counts are the stated trigger for the reconciliation skill, while comparing reports and finding incomplete days are stated triggers for the freshness skill.